The CLAUDE.md for the "Ship Your First Managed Agent" workshop gives Claude Code a pacing rule: "One part per request, then stop." Parts are done in order, so if an earlier one is still a stub, Claude Code does that one first and says so. The only exception is an explicit request for everything, such as "build everything". Stub functions for later parts in `agent.py` must keep their placeholder, because the dashboard uses it to show which parts are on:

```python
raise NotImplementedError
```